A user of Hana's research tool kicks off a large web-archive crawl by mistake and clicks Stop. Hana, who builds the tool's Model Context Protocol (MCP) client, wants that button to reach the server where the crawl runs as a background job.

If the crawl runs through MCP Tasks, the extension for asynchronous long-running operations, the client can send `tasks/cancel` for that task at any time. Hana should word her interface carefully, though, because cancellation in MCP Tasks is cooperative. The server acknowledges the intent to cancel, but it is not obligated to stop the work.

A label such as "Cancellation requested" is therefore more accurate than "Stopped". To learn what really happened, her client can keep polling `tasks/get` until the task reaches a terminal status, which may be `cancelled` but could also be `completed` or `failed`.